A freelance music journalist is drafting a feature on the summer touring season and wants to look up performers, songs and festival bills in the same place where she already works with Claude, instead of switching among websites. The plugin that fits this need is Viberate music data, which is listed in the Claude marketplace on claude.com. Its listing sums it up as "Music industry data inside Claude — artists, tracks, festivals, charts." Those four areas cover what her feature draws on. To get it, she opens the listing at https://claude.com/marketplace/plugins/viberate and selects "Add to Claude," a link that opens in a new tab.